`/semester-handoff`, a skill in the legal-clinic plugin of Anthropic's claude-for-legal repository, requires the clinic's active case list as input. It does not generate handoffs from scratch without clinic data. If the clinic keeps no such list, the skill's instructions have Claude surface that gap as a blocker rather than invent cases to write memos about.